Mapping a patent claim onto a reference raises a threshold question: does the reference count as prior art at all? Claude is told to flag the answer with regard to §102(a)(1), (a)(2) and (b) and the different cutoffs under the AIA and pre-AIA regimes. Where qualification is not obvious, the reference is marked `prior-art-status: needs-evidence`. The instruction is part of the Map step in the `/claim-chart` skill, which ships in Anthropic's litigation-legal plugin.